**We have an asset inventory, but honestly I don't know how good it is. Is there a quick way to test it?**

Anthropic's Michael Moore suggests a spot check in "Seven security projects for defenders to start now" (December 2026). Pick 10 hosts, services, or cloud accounts from last week's alerts and look each one up in your inventory. Then count how many are listed, have a current owner, describe the asset's function, and show what they connect to. This is his first step toward an evergreen estate map, a complete and current map of your assets. He notes that many inventories are incomplete, out of date, or not easily accessible by an agent, which costs responders time during an attack.